**Works on Bedrock, so it works everywhere?**

*Our computer use agent runs fine on Claude Fable 5.2 through Amazon Bedrock with `computer_20251124`. We want to add a Microsoft Foundry deployment with the same tool definition. Any catch?*

Yes: Amazon Bedrock is the single exception. On every other platform, Microsoft Foundry and the Claude API included, Claude Fable 5.2 answers a request containing the `computer_20251124` tool with a 400 error. For those platforms, declare the computer use toolset, `computer_toolset_20260801`, in its place. Swapping the declaration is only part of the work, since your agent loop also has to be updated for the toolset. Claude Opus 5 accepts `computer_20251124` with its beta header, so code ported from that model needs the same change outside Bedrock.